**Questions about viewing projects moved from standalone Claude Design to Claude**

*Where did the canvas go?*
A project moved from claude.ai/design to Claude opens a single page at a time and has neither a canvas nor drawing and insert tools. Comment and Ask Claude are the only items in the bottom bar; look at the top for Pages, Export, and Properties. Converting the page gives you the full canvas and its tools.

*How do I click through a prototype without Play mode?*
Click the links on the page itself. If they don't respond, close Properties or comments, since links pause while either is open. Links to non-page files like PDF or Excel never open, and some same-page jump links don't either.

*Can I present full screen?*
Only a moved slide deck can, through the play icon at the top right in a computer's browser. It has no presenter view.

*Why does one embedded video play and another not?*
The player decides. Vimeo, Loom, and Google Drive embeds can play for viewers who are signed in to Claude and able to open the video. YouTube videos, Google Slides, and other embedded content don't, and a link that opens a new tab usually shows instead. The HIPAA-ready configuration stops videos from all other websites from playing on the page. Videos uploaded to the project aren't affected, and files up to 32 MB move with it.

*Why is a picture missing?*
Pictures linked from other websites don't show. Add them to the project.

*Will links I already shared survive the close on December 14, 2026?*
Links to pages made with "Publish as artifact" will, as those pages are artifacts in Claude. Temporary public links expire in about an hour regardless.